An organization role on Claude Platform settles part of a member's access to workspaces, the subdivisions of an organization. The organization admin role brings Workspace Admin access to all workspaces automatically, and the organization billing role brings Workspace Billing access to all of them in the same way. The organization user and organization developer roles bring no such access: members who hold them must be explicitly added to each additional workspace. The default workspace works differently, since it has no member list and access to it follows the organization role.